**Our lockfile has an old `@anthropic-ai/sdk`, and I've filed the update under routine maintenance. We use the session tool runner with Claude Managed Agents, and one custom tool deletes staging data. Can it wait?**

Treat that update as a safety fix. The session tool runner (`client.beta.sessions.events.toolRunner` in TypeScript) is the SDK helper that executes custom tool calls and sends their results, and it is meant to run only allowed calls. An older runner can run a call that was denied. On an outdated SDK, answering `deny` to your delete tool may therefore fail to stop it from executing. Use the latest SDK version before running destructive tools through the runner. Your own event loop still has to send the allow or deny confirmations, because the runner never sends them.